devextreme-app-setup is a skill in Dx Devextreme, the DevExpress plugin in the Claude marketplace. It sets up DevExtreme in an app that is either new or already exists, built with Angular, React, Vue, jQuery or ASP.NET Core (Razor). Its work includes four tasks: scaffolding a project, installing devextreme and its UI wrapper, picking the version and loading a theme.